A candle retailer wants a sale headline and a product photo dropped into the company's approved layout without anyone editing by hand. Canva autofill does this: it fills a brand template's variable fields and creates a new design. The Canva API reference in the canva-creator skill, from Anthropic's small-business plugin, lists autofill as Enterprise-only and shows the request:

```
POST /autofills
{
  "brand_template_id": "<template_id>",
  "title": "Summer Sale — Post 1",
  "data": {
    "Headline": { "type": "text", "text": "Summer Sale: 30% off candles" },
    "ProductImage": { "type": "image", "asset_id": "<uploaded_asset_id>" }
  }
}
```

Each entry in `data` is a text or an image field. The response is a queued job rather than the design: `{ "job": { "id": "<job_id>", "status": "queued" } }`. Polling `GET /autofills/{job_id}` until `status == "success"` yields `result.design.id`, the value used for export.